**Why the conversation on your phone reset or shows a compaction point**

If the conversation you are following on a phone or browser suddenly resets, `/clear` may have been run in the Claude Code session, because that reset reaches every connected device. If you see progress updates followed by a mark in the conversation, Claude Code was compacting it and is showing where the compaction happened. Both effects come from Remote Control, which shows the conversation in your terminal live on claude.ai/code and in the Claude app.